**Q: Tidying up Cloud KMS, I found key versions tied to our Claude customer-owned storage bucket. Safe to disable or destroy them?**

Leave them alone. That `HSM` Cloud KMS key was created by `customer-bucket-setup-gcs.tf` to encrypt your Google Cloud bucket for Enterprise Frontier Safeguards (beta). Disabling or destroying the key or its versions would make objects unreadable, and so would removing the key's grant to Cloud Storage. Don't change the bucket's default key either.

Two related warnings apply on the Terraform side. Keep `prevent_destroy` in the file, and don't run `terraform taint` or `terraform apply -replace=...` on a grant. As with any change to what the file created, these can lose data or end Anthropic's access to the bucket.